**Q: Subcommands for `/ip-legal:matter-workspace`?**

There are five. The command comes from the ip-legal plugin in Anthropic's claude-for-legal repository and takes the arguments `<new | list | switch | close | none> [slug]`, where a slug is the short name of a matter.

```
/ip-legal:matter-workspace new <slug>
/ip-legal:matter-workspace list
/ip-legal:matter-workspace switch <slug>
/ip-legal:matter-workspace close <slug>
/ip-legal:matter-workspace none
```

`new` runs a short intake and creates a workspace, which holds one client's or engagement's context apart from all others. `list` shows matters with their status and an active flag. `switch` sets the active matter, and `close` archives a matter. `none` detaches from any active matter so that work happens at practice level only.